# Hiding the simulator while Claude keeps testing

Claude doesn't need the simulated device on screen at full size in order to use it. If you want a small view of the device, minimize; if you want it out of sight, close the full-size or minimized view. After closing, the device remains attached and keeps running, with one exception: it can shut down after going unused long enough. Both options apply to the iOS Simulator pane, a public beta feature of Claude Code Desktop on macOS.